**Dropping the tool runner, keeping the URL policy**

*I thought URL restrictions were a tool runner option. If I write the loop myself, do I lose them?*

The URL policy, a check you configure for `navigate` calls, is set on the driver when you construct it. That stays true in Anthropic's example loop for the beta browser toolset that runs without the tool runner. With `MyBrowser` as your `BetaAbstractBrowserToolset20260801` subclass and `backend` as your browser wrapper, the Python SDK takes a keyword argument and the TypeScript SDK takes an options object:

```python
with MyBrowser(backend, url_policy=url_policy) as browser:
    ...
```

```typescript
const browser = new MyBrowser(backend, { urlPolicy });
```

A `ToolError` raised by your policy reaches Claude as written, so leave local paths out of its text.